**Q: If a developer logs in to some other Team org in an interactive Claude Code terminal session, our local deny rules still hold, since we set `allowedAdminConsoleOrgUUIDs`, correct?**

No. In an interactive terminal session, while the developer isn't signed in to your organization, the server-managed settings of an organization not listed in `allowedAdminConsoleOrgUUIDs` take the place of the computer's managed settings, including its hooks and deny rules. Claude Code prompts the developer beforehand only when those settings contain something needing approval, such as hooks or environment variables, that the developer hasn't already accepted. On Claude Code 2.1.337 and later, the MCP servers those settings define don't load. `claude -p`, the Agent SDK, and the VS Code extension are stricter and apply only the restrictions.